**Q: I was planning to zip my input prompts with the output of a Claude message batch, first with first, second with second. Will that line up?**

Don't count on it. The Claude Message Batches API returns results in any order, so the first result may belong to any of your requests. Match on `custom_id`, the label you attach to each request at creation. In the Rust SDK you set it when building the entry and read it back from each result line:

```rust
let request = BatchCreateRequest::builder().custom_id("request-1").params(params).build();

// after the batch has ended
let mut results = batches.results(&batch.id).await?;
while let Some(line) = results.try_next().await? {
    let id = line.custom_id; // look up the original input by this value
}
```

Keep a map from ID to input in place of the zip.